**Q: I'm tidying up my temp folder and found firmware that m5-onboard downloaded. I assume I can delete it without breaking anything?**

Yes, that is safe at any time. In the m5-onboard skill from Anthropic's cwc-makers plugin, the script `fetch_firmware.py` queries the M5Burner manifest API and downloads the appropriate UIFlow 2.0 binary, the firmware that gets flashed onto the M5Stack device, into the system temp directory. The file you found is a cache that is kept between runs. If you clear it, `fetch_firmware.py` simply downloads the binary again the next time the Fetch firmware stage runs.